Three hotel groups license a guest-concierge chatbot that calls Claude through Amazon Bedrock, and each group has asked that retained prompts and responses go to storage under customer control. The vendor's engineer looks for one account-level switch that would cover all three.

Enterprise Frontier Safeguards (EFS) is the feature that fits, but a platform (a company serving Claude to its own end customers through Bedrock) doesn't enable it that way. EFS stays off for the AWS account as a whole and is turned on per Bedrock project. If all three hotel groups are eligible and use EFS, the vendor ends up with three Bedrock projects in its AWS account and three user profiles in its Anthropic organization. Each project is linked to the profile of the one hotel group that it serves. The arrangement applies to the models that EFS covers.